**Q: Asked Claude for a presentation, got the wrong format. How do I fix it? Also, how do I get a whiteboard?**

Tell Claude which kind you wanted, in the same conversation. For a deck as an artifact (work with its own shareable page in Claude), write "make this a Claude Slides deck." If you wanted something to open in PowerPoint instead, write "give me this as a file for PowerPoint."

Whiteboards are requested the same way, by asking in the chat. For example: "Start a whiteboard to plan our product launch." Claude Whiteboards is in beta and available on paid plans (Pro, Max, Ultra, Team, Enterprise). On Team and Enterprise, an owner of your organization decides which kinds of artifacts you can use.